Between oven timers, a bakery owner has little patience for admin panels full of menus and toggles. He already uses Claude to draft supplier emails, and he wonders whether he can manage an automated sales assistant the same way, by typing what he wants.

The MyChatBot connector for Claude works like that. MyChatBot provides an AI sales agent that talks to a business's customers, and the connector links that service to Claude. Through it, the owner builds the agent and runs it from a Claude chat, writing in plain English, without opening a dashboard. He can ask Claude to set the agent up at the start and later return to a Claude chat to run it day to day.